**Sequencing the work across two teams**

*I'm writing the rollout ticket for bringing our own encryption key to Claude Platform on AWS. Our cloud team owns KMS and I own the Claude side. Who goes first?*

The cloud team does. Customer-managed encryption keys (CMEK) on Claude Platform on AWS are set up in four steps, in this order:

1. Create the AWS KMS key, using your key policy.
2. Copy the new key's ARN and hand it over.
3. Add that ARN as an encryption key in the Claude Console.
4. Attach the key to a workspace.

Steps 1 and 2 happen in AWS, and steps 3 and 4 are yours. Flag step 4 in the ticket, because attaching can't be undone: the key can't be removed from the workspace or replaced afterwards.